**Submitting several Message creation requests together in the Claude API**

A developer who wants to submit a group of Message creation requests to the Claude API as one batch issues a `POST` to `/v1/messages/batches`. The name of that operation is Create a Message Batch. The HTTP method matters, because the same path called with `GET` performs a different job: it lists the Message Batches within a Workspace instead of sending a new one.

```
POST /v1/messages/batches
```